`client.organization.api_keys` is the Anthropic Python SDK resource for an organization's API keys, and it has three methods. `retrieve(api_key_id)` calls GET /v1/organizations/api_keys/{api_key_id}, and `update(api_key_id, **params)` calls POST on that same path; both return an `APIKey`. `list(**params)` calls GET /v1/organizations/api_keys and returns `SyncPage[APIKey]`. No create or delete method appears for this resource in the SDK's method reference. Here `client` is the SDK client and `params` holds request parameters.

```python
key = client.organization.api_keys.retrieve(api_key_id)
key = client.organization.api_keys.update(api_key_id, **params)
page = client.organization.api_keys.list(**params)
```